Tomás builds internal tooling and wants to load fix results into a team dashboard without parsing markdown. The Claude Security plugin for Claude Code gives him `patches.jsonl`, found in `<report dir>/patches/`, which holds one record per unit, a unit being one selected finding.

Each record has these fields: `id`, `status`, `base`, `patch`, `note`, `claims`, `untested`, `tests_run`, `reviewed_paths`, `attack_paths`, `attempts`, `confirmed`, `diffstat`, `apply_check` and `decline_reason`. The `base` field is the revision every patch applies to. The `status` is `patch_written`, `declined` or `skipped_stale`, so Tomás can group records by outcome. For units with no patch, `decline_reason` says why none was written, in a sentence a user can read.